`ANTHROPIC_FOUNDRY_AUTH_TOKEN` carries a Microsoft Entra ID access token, which the `ant` CLI can use for Claude in Microsoft Foundry instead of a Foundry API key. The `az` command below obtains the token for `https://ai.azure.com` and stores it in the variable:

```sh
export ANTHROPIC_FOUNDRY_AUTH_TOKEN="$(az account get-access-token --resource https://ai.azure.com --query accessToken -o tsv)"
```

`ant` does not refresh this token. Once it expires, the export has to be run again.